# Editing pass: four vague sentences about EFS, rewritten

An internal wiki page described Enterprise Frontier Safeguards (EFS) and its customer-owned storage, a bucket in the customer's own cloud account. An editor tightened four sentences.

**Before:** "EFS is a standard feature we can switch on."
**After:** "EFS is in beta and is available under our agreement with Anthropic, such as the Internal use only terms, the Commercial Terms of Service, and the Service Specific Terms."
*Reason:* Readers need the release status and the governing terms.

**Before:** "A bucket of our own is recommended."
**After:** "EFS requires a bucket in our cloud account for Sealed Safety Data, the category made up of prompts, responses, and model reasoning encrypted in Anthropic's format."
*Reason:* "Recommended" implied that Anthropic-managed storage could hold this data under EFS, and it can't.

**Before:** "On AWS, Anthropic doesn't hang on to our data."
**After:** "On Claude Platform on AWS, we supply the storage and apply our own access policies and audit logging. Anthropic deletes prompts and responses promptly after the relevant response has been generated and they are written to our bucket."
*Reason:* The rewrite names the platform, the data, and the conditions that precede deletion.

**Before:** "We give Anthropic an S3 bucket and can see what it does."
**After:** "For Amazon S3, we create the bucket, an encryption key that encrypts it, and roles that give Anthropic access. Our account's logs in AWS CloudTrail record each time Anthropic assumes one of those roles."
*Reason:* The original omitted two of the three resources and never said which event is logged.